**Q: I'm new to this. Where in my GitHub repo should skill files go so a Claude Managed Agents session finds them?**

Use exactly `.claude/skills/<skill-name>/SKILL.md`, starting from the repository root. Each skill gets its own directory, one level below `.claude/skills`, with `SKILL.md` directly inside it. Supporting files can live in that same skill directory. A release skill with a helper script would have these paths:

```
.claude/skills/release-process/SKILL.md
.claude/skills/release-process/scripts/run_checks.sh
```

A simpler skill may be just `.claude/skills/code-review/SKILL.md`. Claude Managed Agents (beta) scans for this layout when a session that mounts the repository starts, and each match becomes available to the agent.